A count of 328 nonprofits within months of beta launch, and monthly signups that roughly doubled between January and March 2026, are the growth figures Anthropic's case study gave for one grant prospecting platform. The earlier milestones were 50 signups in the first week after the August 2025 beta launch and 200 nonprofits by the close of the beta period that fall. The platform is Kindora, co-founded by Justin Steele.